A change described as one that "adds no cost" in `/claude-api latency-optimize`, the claude-api skill's latency workflow, is a change that does not raise dollar spend on the Claude API. The description makes no statement about the answers the application produces. Until the project's eval, its test of answer quality, has confirmed the result, such a change may not be called free, safe or incapable of changing answers.